**Two rules for the bad-JSON retry path**

The first rule is a bounded number of attempts when a Claude API tool with `eager_input_streaming` yields JSON that the SDK cannot parse. The second is a narrow catch that handles only the parse error. A broad handler would confuse failed authentication or a rate limit with malformed input and react to the wrong problem. Those conditions arrive as the SDK's typed API errors, such as `AuthenticationError` and `RateLimitError`, and they have to be rethrown.